For a change ticket, an engineer at a stargazing-forecast service has to say who gets access to the company's own key and what that party can do with it.

Anthropic's sample policy for a customer-managed encryption key (CMEK) on Claude Platform on AWS gives a short answer. Besides an admin statement for the AWS account itself, it names one service principal, `aws-external-anthropic.amazonaws.com`, and allows it four actions:

| Statement | Actions |
| --- | --- |
| `AllowClaudePlatformOnAWSCrypto` | `kms:Encrypt`, `kms:Decrypt`, `kms:GenerateDataKey` |
| `AllowClaudePlatformOnAWSDescribe` | `kms:DescribeKey` |

Both statements set `"Resource": "*"` and carry this condition, where `<AWS_ACCOUNT_ID>` is the account hosting the organization:

```json
"ArnLike": {
  "aws:SourceArn": "arn:aws:aws-external-anthropic:*:<AWS_ACCOUNT_ID>:workspace/*"
}
```

The first statement also has a `StringEquals` entry listing compartment IDs. The engineer should use only the principal name that Anthropic publishes, and never a name that arrives by email or chat.